An intranet team at a hotel chain shows each Claude plugin as a card with a summary. They sized the database column at 500 characters because uploaded manifests allow no more than that. One import failed on a longer text, and the text did not match the plugin's own files.

The Plugins API for Claude Enterprise organizations can return this. A plugin's `description` field can hold the full `description` of one of the plugin's skills rather than the manifest's. In that case it can run past the 500 characters an uploaded manifest allows. It can also differ from `.claude-plugin/plugin.json` in the files downloaded from `GET /v1/organizations/plugins/{plugin_id}/versions/{version}/content`.

The team should widen the column to accept longer text and shorten it only when drawing the card. A difference between the API's `description` and the downloaded manifest is not by itself an error.